**An error that retrying won't clear**

Nadia is on call for a logistics company's deployment agent. Its recovery routine keeps trying to turn classifier-based approval back on, and each attempt writes the same line to the log:

```
Cannot set permission mode to auto: auto mode unavailable for this model
```

The agent is built on the Claude Agent SDK, and the routine is requesting auto mode (`auto`), in which a classifier model reviews actions such as shell commands and network requests before they run. Auto mode supports only some models. Calling `set_permission_mode("auto")` in Python or `setPermissionMode("auto")` in TypeScript fails with this error for as long as an unsupported model is active.

Repeating the call under the same model gives the same result. Nadia needs to reorder the routine so that it switches to a supported model first, using `set_model()` or `setModel()`, and only then requests `"auto"`.